Thirty-two million people worldwide is the audience figure given in one Claude marketplace listing, which also claims the largest free library in the world across five kinds of content: meditation, sleep tracks, breathwork, music, and spiritual talks. The service making these claims about its reach and its catalog is Insight Timer, listed under "Emotional health & sleep."